A genealogy service feeds large bundles of transcribed family letters to Claude. It wants only models with adaptive thinking and room for at least 200,000 input tokens, and the developer's first filter assumed that every model record would be fully filled in.

A defensive filter over the Claude Models API list call, in the Python SDK, looks like this:

```python
candidates = [m for m in client.models.list()
              if m.capabilities and m.capabilities.thinking.types.adaptive.supported
              and (m.max_input_tokens or 0) >= 200_000]
```

Two small guards do the work. `m.capabilities and` passes over any model that has no capability data, since that object can be `None`. `or 0` substitutes zero when `max_input_tokens`, the context window, is empty, so the comparison with `200_000` doesn't fail. Iterating the list directly also pages through all models automatically.